**We page the on-call engineer on every `auto` denial, figuring the agent tried something dangerous. Lately the alerts look bogus. What are we missing?**

Your alert assumes every `"deny"` is a verdict on risk, and under the Claude Managed Agents `auto` policy that doesn't hold. Look at the `reason_code` nested in the event's `evaluation`. The value `high_risk` identifies a call the server evaluated as high-risk. The value `indeterminate` on a denial means the server reached no determination and did not hold the call for approval, which can happen, for example, when the organization is out of credits or at a spend limit. Route the two codes separately. For a run of `indeterminate` denials, your credit balance and spend limit are worth checking, though those are examples rather than the only possible causes.